**I've always assumed N tool calls cost N trips through the model. Does having Claude loop over a tool in code change that?**

It does. Programmatic tool calling on the Claude API lets Claude write code that calls your tools inside a code execution container (tool version `code_execution_20260120` or later). When that code loops over items, such as querying sales for each region, model round trips fall from N, one per item, to 1. Large result sets are handled by the code before anything goes back to Claude. Token use drops as well, because Claude receives only the aggregated conclusion, such as the top region and its revenue, rather than the raw rows.